**Manufact plugin: deployment tools**

The Manufact plugin, listed in the Claude marketplace, deploys, monitors and manages MCP (Model Context Protocol) servers and MCP Apps in the Manufact cloud. Six of its tools concern deployments:

- `deploy`
- `get_deployment`
- `list_deployments`
- `stop_deployment`
- `get_deployment_build_logs`
- `get_deployment_runtime_logs`

Two of the six are log tools, and their names separate build logs from runtime logs.